**Update prompt before a user's first sign-in on macOS**

Before a standard user's first sign-in, macOS may request an administrator's name and password to install a Claude Desktop update, even where the app came from the `.pkg` of version 7.37095.0 or later. The condition is per user, and it lasts until Claude Desktop has downloaded the organization's configuration one time for that person. It applies to Macs in third-party (3P) deployments that get their configuration from a bootstrap server or from the admin console.